Six months into a project on glacier melt, a climate scientist finds that the work has grown well past the pilot study, and her group's AI usage allowance no longer covers it. The group is on the Claude Team plan for scientists, Anthropic's discounted plan for verified academic and nonprofit research groups.

The plan names a next step beyond its two seat types, Standard and Premium. When a project outgrows existing capacity, the group can apply for extra usage credits through the AI for Science program. AI for Science is Anthropic's grant program for ambitious research, and it funds months of sustained work through those credits. The credits are something she applies for. They do not come bundled with a seat, even a Premium one with its 5x more usage.